**Of all the components in the Claude for Manufacturing house style, is there one I really can't leave off?**

The freshness banner. The plugin's artifact style guide calls it "the one component that is not optional." Any page built on export-sourced data opens with it, ahead of the numbers, following the rule in `absent-is-not-zero.md`. For each data source it states when that source last refreshed and the window it covers. It takes the form of a panel headed "Sources" containing a four-column table:

```html
<thead><tr><th>Source</th><th>Last refreshed</th><th>Covers</th><th>Status</th></tr></thead>
```

In the guide's example, an inspection export refreshed Aug 14 covers Aug 1–14 and is marked "19 days stale", while NetSuite is marked "Live".